**Four outdated beliefs about the Claude API, corrected**

**"A conversation must start with the user and strictly alternate."** The Messages API relaxed this on October 8, 2024. From that date, back-to-back `user` messages or back-to-back `assistant` messages were merged into a single message where they had previously raised an error. The rule that the first input message be a `user` message was dropped in the same change.

**"Claude Haiku 3.5 could read images from day one."** It reached the Claude API on November 4, 2024, as a text-only model. Vision support was added on February 24, 2025.

**"Every Claude Sonnet 3.5 model got the same features at once."** An upgraded Claude Sonnet 3.5 shipped on October 22, 2024, and the Anthropic-defined computer use tools released that day were for use with that new model. PDF support also started there: November 1, 2024, for the new Claude Sonnet 3.5, then November 13 for all Claude Sonnet 3.5 models. PDF support covers a document's visual content as well as its text, and its beta header requirement ended on December 17, 2024.

**"Prompt caching makes you work out which earlier prefix to reuse."** A prefix is the opening portion of a prompt, and a cache breakpoint marks content for caching. The January 15, 2025, update made the API read automatically from the longest previously cached prefix once a breakpoint is set. Five days earlier, on January 10, caching support within the Message Batches API had been optimized for a better cache hit rate.